**Q: We were planning to keep a separate task list and a separate workspace for our AI agent so it stays out of the humans' way. Good idea?**

Claude Academy's course "Building Effective Human-Agent Teams" points the other way. A human-agent team, meaning people and AI agents working together, uses one roster, one set of artifacts, and one working space. The roster lists who does which job, and people and agents both appear on it with defined roles.

Sharing a space doesn't hand control to the agent. The course pairs the single roster and workspace with human judgment on the most important decisions. So put the agent on the same roster and in the same working space as your people, and keep the biggest calls with humans.